The 15-day look-back window replaces the 4-hour window once a day in a SIEM (security information and event management) integration for Security posture activities. The loop against Anthropic's Compliance API Activity Feed is otherwise the same, and the frequent 4-hour runs continue alongside it. With the wider window, the daily run also reads an activity that becomes queryable up to 14 days after its `created_at`.

```text
query = activity_types[]=org_security_control_attestation_updated
      & created_at.gte={now - 15 days}
      & order=asc
      & limit=5000
```